A provost has to tell a budget committee whether AI teaching assistants have produced measurable results anywhere. She wants one number for adoption and one for academic outcomes.

Anthropic's case study on Praxis AI supplies both. Praxis uses Claude in Amazon Bedrock to build digital twins of professors, virtual teaching assistants available to students around the clock. On adoption, the case study reports a 15x increase in usage of the Praxis platform across higher education. Praxis CEO David James Clarke IV gave the time frame as "15x usage in 6 months." On outcomes, the case study reports a full letter grade improvement in class averages after professor digital twins were implemented. The provost should present these figures as results reported by Anthropic's case study and by Praxis's CEO.